**Q: I'm new to defining tools inside messages. Where does the cache marker go: on the outer block, on the tool definition, or on both to be safe?**

Pick one location. Under the Claude API beta `inline-tools-2026-09-15`, you define a tool by value by appending a `role: "system"` message with a `tool_addition` block, whose `tool` wraps the full entry in `definition`. The `cache_control` marker can sit on the `tool_addition` block itself or inside the definition. Setting it in both places isn't allowed.

Deferred tools add a further limit. A definition that sets `defer_loading: true` must never carry `cache_control`, so if your code adds the marker to definitions automatically, have it skip the deferred ones.